**We route cheap jobs to `claude-haiku-5-5` and still have a service on `claude-opus-4-8`. Do we need to upgrade either before trying pause-and-resume?**

No upgrade is needed, since both models are supported. Resumable Messages, the beta Claude API feature for resuming a paused turn with a token (beta header `resumption-2026-10-08`), works with these models:

- Fable: `claude-fable-5-2`, `claude-fable-5-1`, `claude-fable-5`
- Mythos: `claude-mythos-5-2`, `claude-mythos-5-1`, `claude-mythos-5`
- Opus: `claude-opus-5-6`, `claude-opus-5-5`, `claude-opus-5`, `claude-opus-4-8`
- Sonnet: `claude-sonnet-5-6`, `claude-sonnet-5-5`, `claude-sonnet-5`
- Haiku: `claude-haiku-5-5`

That makes fourteen models. `claude-haiku-5-5` is the single Haiku entry, and `claude-opus-4-8` is the single entry numbered below 5, so compare any other model ID in your router against the list.